A 3D-printing shop runs an agent that repairs customers' model files in bulk. One morning the batch is half done, nothing is moving, and the developer fears the repaired files are lost.

The Claude Managed Agents session shows status `idle` with `stop_reason: budget_reached`. That pairing means the session's list cost, which is everything it consumed priced at public list rates, has reached the session budget. The budget is the hard spend ceiling set when the session was created. The platform has therefore stopped issuing new model requests.

The session is paused, and its conversation history and sandbox are preserved. This differs from `terminated`, the irreversible state in which a session can no longer be used. The shop does not have to start the batch again: changing or removing the budget resumes the paused work automatically.